# How to ask Claude Tag to fix a bug from a report thread

These steps apply when Claude Tag (Claude added to a channel as @Claude) is in your engineering channel and the repository is connected.

**1. Reply in the report's thread.** Ask Claude to reproduce the bug and fix it.

**2. Name the repository.** When a thread starts, Claude has no copy of your code. It clones the repository once you name it in a message, so put the name in your request.

**3. Say when to stop.** A stopping point tells Claude when the fix is finished. One clear choice is the moment a draft pull request is open and CI, the repository's automated checks, passes.

A request with all three parts, for a repository called `billing-service`, could read:

> @Claude please reproduce this bug in `billing-service` and fix it. Stop once a draft PR is open and CI passes.

**4. Watch the checklist.** Claude answers first with a checklist and keeps it current while it works. Open the thread whenever you want to see progress. A message from Claude in the thread marks the end of the work.

**5. Steer by replying.** If the approach looks wrong, write the correction in the thread. You do not need to tag Claude a second time, and the correction can come from anyone in the thread, not only from the person who made the first request. Claude applies the change to the same pull request.